Several exchanges into a coding session on Claude Opus 5.6, a developer learns that suggestions have to follow a strict typing policy. The rule must be added while the history stays identical byte for byte, because that is what lets a request with prompt caching enabled reuse the previously cached prefix. The new rule therefore goes at the end, after the newest `user` turn:

```json
[
  {"role": "user", "content": "Now review the calling code that invokes process()."},
  {"role": "system", "content": "From now on, every suggestion must include explicit type annotations."}
]
```

Only the last two entries of `messages` are shown. The Claude Messages API calls the second one a mid-conversation system message.